A pilot run is the first execution of an eval runner in the claude-api skill's build-eval workflow. It covers the full set of inputs if that is cheap, and a handful otherwise. Its product to inspect is the row the runner wrote, and not only the number it printed. `model`, `usage`, the trace file and any guardrail fields the user picked should all be present and non-trivial. Keep fixing the runner until one row is complete.